An IT trainer, Yusuf, is writing a cheat sheet for staff who work by keyboard alone. He wants the fewest keys that get someone from a Claude conversation into whatever Claude has built, whether it's a doc, a deck or something made without a template.

The artifact panel shortcuts cover this, since they work for every artifact that opens in the current artifact panel beside a conversation. With focus on the artifact in the conversation, Return (Enter on Windows) opens it. Tab then moves between the buttons in the panel's header and on into the artifact. Shift+Tab moves back from the artifact to the header. Yusuf adds two notes: in Safari, use Option+Tab if Tab skips buttons and links, and Tab skips a web page artifact that has no links or buttons.